**Who do we call when something breaks on Claude Platform on AWS, and where do we see our quotas? We're used to living inside Amazon Bedrock.**

Moving from Bedrock to Claude Platform on AWS gives you direct support from Anthropic, plus the Claude Console for quota visibility and usage analytics. You sign in to the Claude Console through the AWS Console. When you contact Anthropic support about a request, give them the value of the `request-id` response header.

Release timing improves too. New models and features typically arrive on Claude Platform on AWS the same day as on the Claude API, whereas Bedrock follows its own release schedule. "Typically" is the right word, since the platform's feature limitations still apply.